Corrections to how @Claude handles alerts in Slack should find their way back into the shared oncall memory, and they should pass through a person on the way. One recurring prompt arranges this: "Every two weeks, review how alert handling went in this channel and suggest changes to the oncall memory for a person to apply." Under that wording Claude suggests and a human makes the change. The README of the claude-tag-oncall plugin recommends adding such a prompt as a periodic self-review routine.